Three to five connection types, visually distinct from one another, is the range recommended for the lines linking components in an interactive codebase map. Those lines end in arrowheads built from SVG markers, such as this polygon filled with #3b82f6 in a marker using `orient="auto"`:

```html
<marker id="arrowhead-blue" markerWidth="8" markerHeight="6" refX="7" refY="3" orient="auto">
  <polygon points="0 0, 8 3, 0 6" fill="#3b82f6"/>
</marker>
```

Both recommendations appear in the code map template that the playground skill in Anthropic's Playground plugin provides.